Transcripts from an eval of a Claude app belong in version control only when they serve as evidence the user wants kept in the repo. Otherwise the recommended commit from the claude-api skill's `/claude-api build-eval` workflow leaves them behind and tracks the rest of `.claude/hillclimb/<flow>/`, along with the runner, inputs and grader. The folder in question is `traces/`, and the exclusion comes from adding the line `**/traces/` to `.gitignore`.